**No ERP connection. Does cost just drop out of the trade study?**

Cost stays in. The trade-study-report skill in the Claude for Manufacturing plugin reads cost from the plant's ERP (enterprise resource planning) system, Oracle NetSuite or Infor M3, when one is connected. When ERP cost is not available, the skill tells Claude to price from a supplied estimate or a document rather than leave cost unscored. The figure has to come with its source. If you paste in an estimate for each design option, for instance, Claude is to use those numbers for the cost criterion and cite that estimate as where they came from.